A ski-wax manufacturer brought its own server certificate to a Claude Enterprise MCP tunnel on Docker Compose. Now the address is being corrected, and the engineer inspected the certificate on one machine and called it done.

The domain check has to reach every host. Besides checking the certificate against the correct domain, run this in each host's deployment directory to print its names:

```bash
sudo openssl x509 -in data/tls.crt -noout -ext subjectAltName
```

Compare the printed names with the correct domain, which an Owner reads on the tunnel's page in claude.ai. If any check fails, renew your server certificate for that domain before applying the change. Setup doesn't run with your own certificate, so it won't issue a new one. Research preview tunnels qualify only on release 3.0.0 or later.